**MCP icon object: which fields are mandatory?**

Only `src`. Under the Model Context Protocol specification (2026-07-28), the `icons` property holds an array of `Icon` objects, and each one needs a `src` URI that points to the image. The three other fields are optional. `mimeType` is for cases where the type the server reports is missing or generic. `sizes` is an array of size specifications. `theme` is either `light` or `dark` and states the preference for the icon's background.

```json
"icons": [
  {
    "src": "https://example.com/icon.png",
    "mimeType": "image/png",
    "sizes": ["48x48"],
    "theme": "dark"
  }
]
```

Even a single icon goes inside the array.